**`claude plugin validate` for a broken manifest**

`claude plugin validate` lets the author of a Claude Code plugin reproduce a corrupt or invalid manifest error. Run in the shell, it shows the same error together with the offending path:

```shell
claude plugin validate <plugin-directory>
```

The author then fixes `.claude-plugin/plugin.json`. Until that happens the plugin can't be installed. If you didn't write the plugin, report the message to the owner of the marketplace, the catalog you installed it from.